**New to Claude Code here. Can Claude work on a feature, or look at a teammate's pull request, somewhere separate from my main checkout?**

That's the job of the `--worktree` flag, short form `-w`. It starts Claude in an isolated git worktree located at `<repo>/.claude/worktrees/<name>`:

```bash
claude -w feature-auth
```

The name is optional, and Claude Code generates one when you leave it out.

For your teammate's change, pass `#<number>`, a GitHub pull request URL, or a GitLab merge request URL as the value. Claude Code then fetches that pull request or merge request from `origin` and branches the worktree from it.